**Desktop app plus third-party provider: move to the terminal**

Lucía builds internal tools at a logistics company that reaches Claude through a third-party provider. She likes working in the Desktop app, but she can't get it to open a pull request for her change, or to follow up on one that she opened earlier.

The Claude Code commands she is after are `/ship`, which opens a pull request or merge request, and `/steward`, which starts a watch (Claude's ongoing work from the session) on one that's already open. In the Desktop app with a third-party provider, both commands can be off. The fix is to run them from the Claude Code CLI. Lucía starts `claude` in a terminal and types `/ship` or `/steward` at the prompt. On a third-party provider, `/ship` also requires Claude Code v2.1.331 or later.